# How to find what you need when building an MCP App

MCP Apps is the official Model Context Protocol (MCP) extension for interactive user interfaces. Its material is spread over a few places, and each step below points to the right one.

1. **Learn the concepts.** Read the guide titled "MCP Apps overview".
2. **Build something.** Continue with the second guide, "Build an MCP App".
3. **Get the SDK.** The package is `@modelcontextprotocol/ext-apps`. Its home is the GitHub repository modelcontextprotocol/ext-apps.
4. **Look up the API.** The API documentation is published at apps.extensions.modelcontextprotocol.io.
5. **Check the rules.** When you need the extension specification itself, go back to modelcontextprotocol/ext-apps, which holds the specification alongside the SDK.
6. **See what is being worked on.** The MCP Apps Working Group, which maintains the extension, tracks live work in the issue tracker and pull requests of that same repository.

If your concern is with the learning material or tooling, there is a workstream for it. The group's charter, whose initial version is dated 2026-05-21, lists "developer experience and ecosystem adoption" with the status Maintained and names @idosal (Ido Salomon) as its champion. That workstream takes in the reference host, authoring tools, examples, documentation, accessibility, and discovery coordination. A gap in an example or a question about accessibility falls under that heading, and the repository's issues and pull requests show any current activity on it.